**Q: My understanding is that the ip-legal setup interview asks about approval chains for both in-house counsel and larger firms, just with different questions. Is that right?**

Yes. The cold-start interview of the ip-legal plugin, part of Anthropic's claude-for-legal repository, asks in-house, midsize-firm and large-firm users about their approval chain so it can build a formal approver chain for each letter type. The emphasis shifts with the setting. A midsize or large firm is asked about its approval chain, its partner sign-off thresholds, and who approves assertion letters. An in-house user is asked about the approval matrix, who the GC (general counsel) is, and when something goes to the business or to outside counsel. These questions come up in Part 4 of the interview.